**Fixing "Claude can't work with you" when another Claude organization is paired in the Grid**

"Claude can't work with you in this conversation" is the notice Claude Tag shows a sender in a Slack channel shared across Enterprise Grid workspaces when it can't confirm their workspace belongs to the conversation's Claude organization. If another Claude organization is also paired in the Grid, the fix has two parts, and both are needed. Add the sender to a workspace paired to your Claude organization, and use a channel that belongs to that workspace alone. The next mention shouldn't trigger the notice.